**Q: If I take away someone's seat in Claude for Government, does that delete their account or strip their admin rights? One of our Owners doesn't use the models at all.**

It does neither. On the **Users** page, the **Seat tier** dropdown on a person's card moves them onto a different tier or back to **Unassigned**. An unassigned user has no model access but keeps their account and any admin access, so your Owner could still work in the admin portal.

Two limits apply. An Owner can't change the seat tier of a Primary Owner, the role that holds every Owner ability plus control of the Primary Owner role. For users your directory provisions, provisioning can also overwrite the tier you set, including **Unassigned**.